**How to gate agent work the way etoro does**

etoro, a regulated trading and investing company, runs more than 20 of its own agents built on Claude Code. The steps below restate the controls described in Anthropic's case study of the company.

1. **Decide what your engineers own.** etoro placed Claude Code at the center of every agent and stopped maintaining the agent loop itself. Its engineers build how agents route work, delegate to each other, judge their own output, and stay safe.
2. **Review each change with both people and automation.** Code at etoro merges through human review, and automated code review checks every pull request (a proposed code change) for gaps against the spec.
3. **Send agent changes through a gated lane.** Nothing takes effect without approval.
4. **Treat a new agent as code.** Each etoro agent lives in the company's repository, and engineering signs off through a pull request that must pass CI, the continuous integration checks.
5. **Test each release.** Every production deploy also needs agents to test it.
6. **Separate the agents.** etoro's agents work across architecture, IT operations, DevOps, banking, finance, and marketing, and each has its own identity, memory, and sealed environment. CEO Yoni Assia said: "The neo-banking agent and the marketing agent can't touch each other's world, by architecture, not by promise." The case study credits this separation with letting a regulated company trust them.

Two cautions come with the process. What an agent learns stays more fluid than its code, because its memory changes as it works. Assia also acknowledged that Claude is "sometimes confidently wrong about our own conventions." According to the case study, tests, code review, and staged rollouts catch those slips before they ship.